**Q: For a response-rate endpoint in the clinical-trial-protocol skill, I enter the rates as decimals like 0.60 rather than 60, yes?**

That's right. A response rate is a binary endpoint, and Step 4 of this skill from Anthropic's anthropics/healthcare repository tells Claude to ask for two proportions, each expressed as a number between 0 and 1. One is the expected proportion in the control group, where 0.60 stands for 60%. The other is the expected proportion in the treatment group, where the skill's example is 0.75 for 75%. Claude also asks you for the study design, either superiority or non-inferiority.